Status-message scaffolding is prompt text that forces an agent to report at set points, for example:

```text
After every 3 tool calls, summarize progress
```

On Claude Opus 4.8, try removing it. The model provides more regular, higher-quality updates to the user throughout long agentic traces, meaning extended runs of agent work. A forced interim summary may therefore no longer be needed in prompts for this model.